**The file downloaded, but the state report has no path. Bug?**

That is intended unless two conditions hold together. The browser toolset in the Anthropic Python and TypeScript SDKs (beta) puts a download's `path` into the state report only if:

1. The file policy has `expose_download_paths` (Python) or `exposeDownloadPaths` (TypeScript) set to true.
2. The downloaded file is located within the download directory, which you set with `download_dir` or `downloadDir`.

Fail either one and the SDK leaves `path` out. Check the option on your `BetaLocalFilePolicy` or `BetaNodeFilePolicy` first, since a policy built with `expose_download_paths=False` never reports it. If the option is true, confirm that your driver saves files into the directory the policy names.